# `@Claude !restart` in Claude Tag

`@Claude !restart` is a Claude Tag command sent in a Slack thread whose session is stuck. It archives that session and starts a fresh one that rereads the thread, so a follow-up message in the same thread gets an answer. Restating the request in a new thread also works. Use `!restart` as a last resort: it abandons whatever the session was midway through, with no way to resume it, and a silent session may still be working through a long task.